A shell-command row in Claude Code's agent view is a background row that runs a shell command. When such a row isn't responding, Claude Code never restarts it for you, because restarting would execute the command a second time. To stop it, press `Ctrl+X` on the row in agent view or use the shell:

```bash
claude stop <id>
```

If you want the command to run again, dispatch it again yourself.